Liam is reviewing translated code for a messaging client. The original language has a feature the new one lacks, and he has found it rendered one way in a parser and a different way in a network module. Nearby is another feature nobody has written a rule for.

Section 2 of the Claude Code Migration Kit's `templates/RULEBOOK.md` covers both cases. Every construct of the source language that the target lacks gets exactly one canonical translation, listed in a table with notes or evidence. The template's sample rows include null or optional values mapped to `Option<T>`, never sentinel values, and inheritance mapped to trait plus composition. An implementer who invents a second mapping for a listed construct is violating a rule, so Liam rejects the variant. For the unlisted construct, his job as reviewer is to flag it for the table.